**What "holding" means for the wait tool**

"Holding" is the term in async tools (Claude Messages API) for leaving a call to the `wait` tool without an answer for some time. Async tools let an application reply to a slow tool call with `status: "running"` and deliver the outcome later, and Claude calls `wait` when it has nothing else to do or say until then. The response that contains the `wait` call has already come back to the application, so a hold keeps no request or connection open. The application sends its next request once it's ready to answer.